Some work is best done by going back and forth with Claude until an answer takes shape, and that collaborative style is what a chat offers. Other work can be handed off: the person explains the task, gives Claude the context and tools it needs, says what a good result looks like, and returns later to a completed piece of work. Handing off work in this way is how people use Claude Cowork.